**Keeping scores comparable across rounds**

Hill-climbing a Claude-powered app depends on setting one round's eval score beside earlier ones. To keep that history directly comparable, no round is limited to a subset, such as only the cases that a change was aimed at. All cases are executed each time, with the number of repetitions (reps) that was chosen for the loop. In the `/claude-api hillclimb` workflow, this full eval pass is the Run step of each round.